For a tabletop-game rules assistant, loading an expansion adds a long tool definition partway through the chat, and the developer wants prompt caching to cover it. The first draft puts a `cache_control` marker on the block and copies another into the definition "to be safe."

Under the Claude API beta `inline-tools-2026-09-15`, a tool defined in a message arrives as a `tool_addition` block inside an appended `role: "system"` message, with the full tool entry in `definition`. The `cache_control` marker goes in exactly one of two places: on the `tool_addition` block or inside the definition. It must not be in both, so one of the draft's markers has to go.

There is also a case with no marker on the definition at all. If an expansion's tool sets `defer_loading: true` inside `definition`, that deferred definition must never carry `cache_control`.